**Can Claude Tag reach a service that lives only on a private network?**

An internal API that answers only inside a company's private network is out of reach for Claude Tag sessions in an Anthropic-hosted environment. PrivateLink and VPC peering don't offer a way around this, since private networking of that kind isn't supported. To be connected from that environment, the API has to meet the internet reachability requirement by accepting internet traffic, and an IP allowlist can optionally narrow who gets in.